**Our secret store hiccupped right after a successful refresh, and the Java sample threw `RefreshOnHoldException`. Are the new tokens gone?**

No. In Anthropic's refresh sample for Claude Platform OAuth Linked billing (beta), when only the write failed, the exception's `newTokens` holds the tokens to store. Save them and don't refresh again.

The exception means a refresh token must not be sent again, and `refreshConnection()` keeps failing on every later call for that customer. The stored record keeps `onHold` and `holdReason` so you can see why. C# and PHP also use `RefreshOnHoldException`. In Python, `refresh_connection()` raises `RefreshOnHoldError`, the fields are `new_tokens`, `on_hold` and `hold_reason`, and the reason is `"lost"` or `"invalid_grant"`.